A competitor mention filter keeps a Claude customer support chatbot from naming any competitor's products or services, which maintains brand focus. Increasing output consistency is a companion guardrail. It prevents Claude from changing style or going out of character, and it is meant to hold even during long, complex interactions.